**Catching wiring bugs before paying for a full eval pass**

A wiring bug in an eval for a Claude-powered app can waste an entire paid pass over the test cases. Most of these bugs can be found in minutes, before any paid call is made. The step that finds them is an audit of the runner (the script that executes the app on each input) and the grader (the method that scores each output), performed ahead of the first paid run.